All the people at one company share a single Claude API user profile, so the profile ID alone doesn't show Anthropic which of them made a request. To tell them apart, you can add an identifier for the person, although doing so isn't required. It doesn't go in the user profile's `metadata` field. It goes on the Messages request itself, alongside the company's profile ID, as `metadata.user_id`.